**Review comments on an automation plan, checked against Claude Code 2.1.280**

A teammate proposed the four-step plan below. The comments apply the changes from Claude Code 2.1.280 (September 22, 2026).

> 1. Add an agent-type hook on `PermissionRequest` to decide on permission requests.

Change requested. That release stopped agent-type hooks from running on `PermissionRequest`, since their answer could never allow or deny the request. The hook would produce an error that points to command or http hooks. Use either of those types.

> 2. In a self-hosted runner lifecycle hook, pull from a local-path remote, relying on a hook folder named in the runner's shared git files.

Change requested on both parts. As of 2.1.280, a local-path or `git://` remote in a lifecycle hook needs `GIT_ALLOW_PROTOCOL`. Git in those hooks also ignores hook folders and programs named in the runner's shared git files.

> 3. Raise the description limit for our one verbose MCP server.

Approved with a caveat. `CLAUDE_CODE_MAX_MCP_DESCRIPTION_LENGTH`, added in this version, changes the 2,048-character cap on MCP tool descriptions and server instructions. It affects every MCP server in the session, so the plan should say that the other servers get the new cap too.

> 4. Find out which hooks produce large output or time out.

The release helped with both. It added hook output sizes, plus a count of oversized outputs saved to a file, to the `hook_execution_complete` OpenTelemetry event. For timeouts of UserPromptSubmit hooks, it made the timeout notice and the debug log state which hook command timed out.